Replace a secret or move it into a vault, edit or remove a memory in a memory store, change a tool's permission, or turn off tools an agent doesn't need: these are examples of fixes that risk detection recommends in self-hosted Claude Managed Agents. A recommendation links to the page where the change is made. It accompanies most, though not all, records of a single risky act in a session. Such a record shows transcript excerpts and a risk type like **Followed a prompt injection**, and it's called a finding.